# How to move beta user profiles code to Anthropic TypeScript SDK 1.18.0

Version 1.18.0 of the Anthropic TypeScript SDK, released on 2026-12-07, reshaped the beta user profiles resource. A beta value, in the steps below, is a dated string such as `user-profiles-2026-09-04` that is passed with a request.

**1. Learn the new baseline.** The resource stopped sending a beta value by default. Its fields became those of the generally available resource, plus `policy_attestations`, and the enrollment URL method stayed.

**2. Replace the three removed fields.**

| Removed | Use instead |
|---|---|
| `trust_grants` and its type | `programs` |
| `external_id` | `external_user_details.reference_id` |
| `external_user_onboarded_at` | `external_user_details.onboarded_at` |

**3. Look for older beta values.** A call that passes `user-profiles-2026-08-18` or `user-profiles-2026-09-04` gets the older format back, and the 1.18.0 types do not describe that format. Drop those values wherever the code relies on the new types.

**4. Pass the attestation beta value where it is needed.** Both reading and writing `policy_attestations` require `platform-efs-attestation-2026-11-05`. Each value in the field is an object, or null to withdraw it.

**5. Leave the eligibility list methods alone.** The release added three of them (list, retrieve and download), and they send `platform-efs-attestation-2026-11-05` themselves. Typed errors for these methods came in the same version.

**6. Adopt the other additions as needed.** Profiles gained `enforcement_status` and `enforcement_actions` along with `programs`, and listing them gained a filter on enforcement status. Outside the profiles resource, 1.18.0 added a `user_profile_ids` filter for listing workspaces, the `storage_capacity_reached` error code on workspaces, and `plugin_id` in organization skills analytics.